**Eleven plugins to get started**

Eleven plugins that Anthropic's own staff had built and used were open-sourced to give users a starting point. They covered Sales, Finance, Data, Legal, Marketing, Customer support, Product management, Biology research, Productivity, Enterprise search, and Plugin Create/Customize. The release accompanied the addition of plugin support to Cowork, Anthropic's product in which Claude delivers finished work toward a user's goal and in which a plugin packages skills, connectors, slash commands, and sub-agents.